One ever-growing notes file is the wrong design for cross-session knowledge in Claude Managed Agents. A single file in a memory store (public beta) cannot exceed 100KB, and the recommended approach is to keep many small files. Formatting standards could live in one file and user preferences in another, each at its own address. Such a file is called a memory: a text document that belongs to one store and is identified there by its `path`.